Adverse admissions, inconsistency with prior positions and coordination-of-comment concerns involving trade associations are three things that could go wrong when a company files a regulatory comment, according to Anthropic's claude-for-legal repository. Three questions for an attorney accompany them: whether to file at all, whether to file jointly through a trade group, and whether there are positions the company should not take. Both lists appear in the attorney brief that the regulatory-legal plugin's `comments` skill offers to non-lawyer users.